**Q: My RAG pipeline uses embeddings for retrieval, so it understands meaning. Isn't that always enough to get the best chunks?**

No. In a RAG (retrieval-augmented generation) pipeline, semantic search alone does not always return the best results. Semantic search works on meaning, not on exact text, so it can overlook a chunk that holds the very keyword the user typed. The Claude Academy course "Claude with Amazon Bedrock" raises this as a problem you discover quickly while building a pipeline: some queries depend on precise keyword matches, and those call for a different approach. The remedy taught in the course is to pair semantic search with lexical (keyword) search using the BM25 algorithm.